The agent object returned by Go's `client.Beta.Agents.New(ctx, anthropic.BetaAgentNewParams{...})` bundles a name, model, system prompt and tools for Claude Managed Agents. It is versioned and meant for reuse across sessions, so its ID is stored and the create call stays out of the request path. `client.Beta.Sessions.New` points at an agent, which therefore has to exist first.

```go
agent, err := client.Beta.Agents.New(ctx, anthropic.BetaAgentNewParams{
    Name:   "Review Assistant",
    Model:  anthropic.BetaManagedAgentsModelConfigParams{ID: "claude-opus-5-6"},
    System: anthropic.String("You review pull requests."),
})
if err != nil {
    panic(err)
}
fmt.Println(agent.ID, agent.Version) // store for later sessions
```